A team that wants Zoom Team Chat to carry CI/CD build notifications, server monitoring alerts, scheduled reports or system health checks is building a notification use case. One that wants approval requests, task assignment, status updates or form submissions handled in chat is building a workflow use case. Both sets of examples are listed, under those two category names, by the Zoom plugin's `build-zoom-team-chat-app` skill, a partner-built reference in the `anthropics/knowledge-work-plugins` repository.